Deploying to two Claude API organizations from one Terraform configuration means acting as two identities. Keep the default Anthropic provider block for the first, which uses whatever the environment provides. Describe the second in another block with an `alias`, its own `organization_id` and a `profile`. To hand that block to a whole module, use `providers`; for an individual resource, write `provider`.

```hcl
provider "anthropic" {
  organization_id = var.organization_id
}

provider "anthropic" {
  alias           = "research"
  organization_id = var.research_organization_id
  profile         = "research"
}

module "research" {
  source    = "./modules/research"
  providers = { anthropic = anthropic.research }
}
```